Remote Control in Claude Code synchronizes a local session across every device connected to it. Both the conversation and the progress of subagents and dynamic workflows stay in sync. As a result, the terminal on your machine, a browser at claude.ai/code and the Claude app on your phone can all be used at once, and you can send messages from any of them interchangeably.